Supplier catalogs reach a restaurant purchasing app in two ways: some sit on disk, and others must be fetched from a link. The developer, working in Python, needs both turned into a string that can ride inside a Claude Messages API request. That string is the `data` field of a `document` content block with a `base64` source. Either way the recipe is the same: get the bytes, pass them to `base64.standard_b64encode`, and call `.decode("utf-8")` on the result. A local file is opened in binary mode (`"rb"`), and a remote one is downloaded with `httpx2`, following redirects.

```python
import base64
import httpx2

# Local file
with open("document.pdf", "rb") as f:
    pdf_data = base64.standard_b64encode(f.read()).decode("utf-8")

# Or a remote file
pdf_url = "https://example.com/catalog.pdf"
pdf_data = base64.standard_b64encode(
    httpx2.get(pdf_url, follow_redirects=True).content
).decode("utf-8")

block = {
    "type": "document",
    "source": {"type": "base64", "media_type": "application/pdf", "data": pdf_data},
}
```